**I keep seeing "adequacy decision" mentioned about Claude data leaving Europe. Is that something Anthropic decides for itself?**

No, the recognition comes from the European Commission, not from Anthropic. Adequacy decisions cover transfers to countries that the European Commission has recognized as having adequate data protection standards. Anthropic uses them as one of two ways to protect data that it transfers outside the European Economic Area (EEA) or the UK; the other is Standard Contractual Clauses (SCCs) in legal agreements with its partners. This describes Anthropic's consumer products, such as Claude Free, Pro and Max, including Claude Code used from accounts on those plans. Claude for Work and the Anthropic API are commercial products and are described separately.